**Getting skills from MCP servers on Bedrock, Vertex and Foundry**

Teams that run Claude Code on Bedrock, Vertex, Foundry or another cloud gained beta access to skills from MCP servers in version 2.1.347, under two conditions. Runs through `claude -p` are left out. An admin also has to turn the feature on in managed settings, which means giving the value `false` to the setting `disableDirectMcpSkills`.